Enabling HIPAA for the first time in a Claude Enterprise organization is done by the Primary Owner, and it applies the unified HIPAA configuration in the same step. That configuration is the organization setting under which a Business Associate Agreement (BAA) with Anthropic can cover chat, local Claude Code and Cowork, and several cloud features. Enabling HIPAA can't be undone from organization settings, so download and review the BAA and the Implementation Guide before you enable it.